A sales assistant that Ben runs gains access to a pricing lookup partway through long conversations. He swaps in a new tool list at that moment and finds that those requests no longer hit the prompt cache.

Changing the `tools` param in the middle of a conversation misses the prompt cache for everything sent so far. The `inline-tools-2026-09-15` beta sends a tool change as a message instead, and in the Anthropic Python SDK tool runner `runner.add_tools()` and `runner.remove_tools()` do that for him. `tools` is then sent exactly as first passed on every request. The runner doesn't add the beta, so Ben passes it:

```py
runner = client.beta.messages.tool_runner(
    max_tokens=1024,
    model="claude-sonnet-5-6",
    betas=["inline-tools-2026-09-15"],
    tools=[search_accounts],
    messages=[{"role": "user", "content": "Draft a quote for this customer."}],
)
for message in runner:
    if pricing_just_enabled():
        runner.add_tools(lookup_price)
```